The ERP Post-Sync report (`POST_SYNC_JOURNAL`) from TRES Finance is analyzed through its raw_data tab. According to the tres-report-analyzer playbook in the TRES Finance plugin for Claude Code, Claude should break down the Sync Status column into counts of Synced, Failed and Pending entries and list all failed syncs with their error messages. It should also give the date range of the synced entries and verify that total debits equal total credits across all synced entries.